**Why a matching channel ignored its rule's environment**

A Slack channel's name can match a pattern and its new Claude Tag sessions can still start on the environment set for the workspace or the organization-wide **Slack** page. One cause is that this setting points to a self-hosted environment restricted to some members. Claude Tag leaves such an environment in place and skips the channel rule, the name-matching rule that would otherwise have overridden that setting.